"A host is not a tenant" is a warning in the openshell-policy quickstart (anthropics/claude-quickstarts) about writing a ceiling, the signed limit on an agent's network access in NVIDIA OpenShell. Allowing `github.com` or an object store allows every account on it, including one the attacker owns, reached with credentials the attacker supplies in the prompt. The remedy is to pin paths to your organization, as in `/repos/<org>/**`, and to allow write methods on a shared host only under such a path.